# Briefing: Benchmarking Research Impact Against Other Work

**Subject.** The scientific-problem-selection skill in Anthropic's bio-research plugin (knowledge-work-plugins repository) includes a reference called Optimization Function Selection, which helps a scientist choose how a project's impact is measured. Each evaluation framework, such as basic science or technology development, has two scoring axes. Two phases of the workflow place a project alongside other work.

**Phase 5, Comparative Assessment.** The premise is that comparing projects is worthwhile even when absolute impact is hard to estimate. The scientist's project is set beside two alternatives, drawn from the literature or hypothetical. A table records each project's framework, its X-axis and Y-axis scores (Low, Medium or High, with reasoning) and an overall assessment.

**Phase 8, Literature Benchmarking.** The reference instructs Claude to use PubMed to benchmark impact in the user's area. Searches should cover three things:

1. *Impact exemplars* are papers the user considers high-impact in the field. For each, the questions are which framework it used (implicitly or explicitly), how it scored on the axes, and what made it successful.
2. *Analogous projects* use similar approaches or systems. The interest lies in how they were evaluated, what impact they achieved, and what their framing can teach.
3. *Field expectations* describe what is typical for the area: whether basic science papers are common, whether technology development is valued, and what level of impact is "good enough."

**What the scientist supplies.** For Phase 8, Claude is directed to put three questions to the user:

- "What papers should be analyzed as benchmarks?"
- "What search terms capture the field's impact exemplars?"
- "Are there specific journals or authors whose framing to emulate?"